**First check when past Claude conversations vanish in Office for Windows**

Past conversations that seem to have disappeared on a Windows machine may simply belong to a different Office account. Returning to the Office account that was originally signed in restores them without any file copying or repair work. For that reason, the signed-in Office account is the first thing to verify when Claude for M365 chat history looks missing on Windows.